For months, a wine shop's backend has asked Claude for bullet points about each tasting night and then pasted them into slides with hand-written layout code. The Go developer would rather receive the finished presentation file.

Anthropic's `pptx` Agent Skill fits this job. A skill is loaded through `Container`, and it requires a code execution tool in `Tools`. One non-beta call in the Anthropic Go SDK covers it:

```go
skills := []anthropic.SkillParams{
    {Type: anthropic.SkillParamsTypeAnthropic, SkillID: "pptx", Version: anthropic.String("latest")},
}

response, err := client.Messages.New(ctx, anthropic.MessageNewParams{
    Model:     "claude-opus-5-6",
    MaxTokens: 16000,
    Container: anthropic.MessageCreateParamsContainerUnion{
        OfContainers: &anthropic.ContainerParams{Skills: skills},
    },
    Tools: []anthropic.ToolUnionParam{
        {OfCodeExecutionTool20260521: &anthropic.CodeExecutionTool20260521Param{}},
    },
    Messages: []anthropic.MessageParam{
        anthropic.NewUserMessage(anthropic.NewTextBlock("Create a 3-slide presentation on Rioja wines")),
    },
})
if err != nil {
    log.Fatal(err)
}
```

The generated file is found through the code execution result blocks in `response.Content`, which list a `FileID` for each file written. The shop then fetches it with `client.Files.Download`.